A business owner could sign a contract believing that liability is limited when the document has no cap at all, if the review covered only the clauses on the page. To prevent this, a standard clause that does not appear should be reported as a red flag with an explicit "Missing" label, as in "🔴 Missing: No liability cap." Claude receives this instruction from the contract-review skill of Anthropic's Small Business plugin.